A junior associate has just joined a wealth firm and sees two unfamiliar platform names cited throughout a client's private-investment brief. He wants to know what each one contributes before he sits in on the meeting.

The brief came from the alts-brief skill in Anthropic's Claude for Financial Advisors plugin, which assigns each system a role. It describes iCapital as the alts platform book, where "alts" means alternative investments such as private equity and private credit. That book covers positions, valuations, cash flow and performance metrics that iCapital itself computes. It describes CAIS as the alts platform book for funds held through CAIS. The skill reads both, along with Addepar, when it gathers the alternatives book. Where more than one platform returns data, each figure is labeled with its platform, so the associate can tell which numbers came from iCapital and which from CAIS.